**The Demographic and Health Surveys MCP: aggregate data for AI tools**

Demographic and Health Surveys is a listing on the Claude marketplace that supplies data from The Demographic and Health Surveys (DHS) Program. According to the listing, the DHS Program covers more than 90 countries and includes 450+ nationally representative household surveys on population, health, and nutrition. The listing describes itself as an MCP, and its function is to let AI tools send queries to the public aggregate-indicator API that the DHS Program provides.

The word "aggregate" marks what kind of data is involved. An aggregate indicator is a summary figure for a group of people, whereas an individual-level record holds the information collected about a single respondent. The DHS MCP works with the first kind only. It exposes no individual-level survey records, and access to those records, known as microdata, is still governed by the registration flow that DHS already has in place.

Within that boundary, the range of subjects is broad. The MCP is meant to answer questions about fertility, mortality, maternal and child health, nutrition, and family planning, and the listing adds "and more" to indicate that these five topics are not the complete set. Results can also be disaggregated, meaning broken down into subgroups. Four dimensions are named for this purpose: sex, age, residence, and wealth. A nutrition result broken down by wealth is still a set of group figures, so disaggregation of this kind is consistent with the rule that no individual records are exposed.